Hana has just been given access to her team's Google Cloud project and wants a quick test: send Claude one line from JavaScript and print whatever comes back.

With the Anthropic SDK for Google Vertex (`@anthropic-ai/vertex-sdk`), she creates an `AnthropicVertex` client and calls `client.messages.create`, passing the messages, the model and `max_tokens`:

```js
import { AnthropicVertex } from '@anthropic-ai/vertex-sdk';

const client = new AnthropicVertex();

async function main() {
  const result = await client.messages.create({
    messages: [{ role: 'user', content: 'Hey Claude!' }],
    model: 'claude-sonnet-5-6',
    max_tokens: 300,
  });
  console.log(JSON.stringify(result, null, 2));
}

main();
```

The request reaches `claude-sonnet-5-6` through Google Vertex AI. Since the client is created without arguments, it reads the `CLOUD_ML_REGION` and `ANTHROPIC_VERTEX_PROJECT_ID` environment variables and also goes through the standard `google-auth-library` flow.